One of the four platforms that offer programmatic tool calling (Claude invoking your tools from code in a sandboxed container, through the Messages API) has no Claude Mythos model among its supported models: Claude Platform on AWS. To pair the feature with Claude Mythos 5, Mythos 5.1 or Mythos 5.2, use Microsoft Foundry (hosted on Anthropic), Claude Models on Google Cloud (Anthropic managed), or the Claude API.